Pausing a Realize campaign, resuming it, editing a display item or creating an account-level conversion rule are all write-intent requests. In the Realize Plugin from the Claude marketplace, any such request activates manage-campaigns. That component does its creating and updating of campaigns, native and display items and conversion rules through the write tools of the Realize MCP.